The Shippo plugin, according to its listing in the Claude marketplace, connects users to USPS, UPS, FedEx, DHL, and 40+ carriers. A carrier here is a service that transports packages. The listing gives the purpose of these connections as letting a user "handle a shipment end to end right inside Claude."